Hannah leads a help desk team and has one invented policy document and customer question for testing a chatbot. She wonders whether asking for another will give her a copy or something usefully new.

One run in the Claude Cookbook recipe "Generate synthetic test data for your prompt template" shows such a case. The Python notebook called its helper again with the same planning text (the saved plan describing realistic values) and with the first test case in the example list:

```python
result = get_test_data(prompt_template, USER_EXAMPLES, planning_text)
```

In that run, `claude-sonnet-5-5` kept the fictional Acme Corporation and the sectioned Q&A format but wrote a different policy knowledge base and a different question. The return window changed from 30 days to 45 days. The customer asked about worn Acme Anvil Boots instead of Acme Rocket Skates. Hannah can make the same call to get her second test case.